A museum's cataloguing agent on Claude Haiku 5.5 looks up provenance records for hundreds of objects in one conversation. The developer plans a helper that goes back through the history and trims each old lookup to a single sentence before sending the next request.

That helper should not ship. Claude Haiku 5.5 is a model with preserved thinking, as are Claude Sonnet 5.5, Claude Opus 5.5 and Claude Fable 5.2. On these models, when an application edits an earlier turn, and shortening a tool result is such an edit, the thinking blocks that already follow that turn become invalid. The Claude API can then answer the request with a 400 error.

The developer should leave earlier turns as they were sent and use server-side compaction, which replaces carried history with a summary and doesn't count as rewriting a tool result.